**When an older model gets every tool definition upfront**

If the Claude Agent SDK is loading all tool definitions upfront, the model may be too old for on-demand discovery. On Google Cloud's Agent Platform, models earlier than Claude Opus 4.5, Sonnet 4.5, and Haiku 4.5 get upfront loading, because their serving stacks reject a required beta header. Outside that platform, support begins with Opus 4, Sonnet 4, and Haiku 4.5 and continues with later models. These are the model requirements of tool search, and no `ENABLE_TOOL_SEARCH` value lifts them. Separately, Microsoft Foundry deployments hosted on Azure do not support the feature.